`profile`, which pins an Anthropic Terraform provider block to one credential profile on the Claude API, is unavailable once the block sets `platform = "bedrock"`. Claude Managed Agents on Amazon Bedrock also rules out `base_url`, `organization_id`, `auth_token` and `api_key`. The similarly named `aws_profile` is the argument that does work there, and it selects a named set of AWS credentials.

```hcl
provider "anthropic" {
  platform       = "bedrock"
  aws_region     = "us-east-1"
  aws_account_id = "123456789012"
  aws_profile    = "agents"
}
```